Anthropic can't tell on its own that the cloud account from which a team calls Claude belongs to a particular organization. The proof is a short setup that only someone who administers the account can run, followed by a check from the Verification Portal, Anthropic's place for requesting programs. This procedure is called linking a cloud account, and its stages run in order: identify the account, grant verification access, then verify. It is available for AWS accounts, Google Cloud projects, and Azure subscriptions.